`CLAUDE_GATEWAY_KEY_EXCHANGES` is an environment variable that can return the Claude apps gateway to the X25519 TLS key exchange. It matters from v2.1.354, where the gateway opens TLS connections with P-384 in place of X25519. If a server or proxy closes or ignores those connections, the gateway exits at startup with `Client network socket disconnected before secure TLS connection was established`, `outgoing request timed out after 3500ms`, or `SSLV3_ALERT_ILLEGAL_PARAMETER`. Add this to the gateway's environment variables to go back:

```
CLAUDE_GATEWAY_KEY_EXCHANGES=X25519MLKEM768:X25519:P-256:P-384:MLKEM1024
```